**Q: I assumed every thread's `agent` field has an `id` and `version`, but some threads in my workflow run have neither. Is that a bug?**

No, those threads run inline agents. In Claude Managed Agents (beta), the `agent` field shows which agent a thread runs, and its contents depend on where the agent came from:

- An agent you listed in the `predefined_agents` list of `workflows`, inside the `multiagent` block, shows its `id` and `version`. The thread of a subagent you listed shows both as well.
- An agent that the workflow defines itself, called an inline agent, has `type` `inline` and no `id` or `version`.

A workflow is a program that your session's agent writes, so it can define agents you never listed. Check for `type` `inline` before reading `id`.